VS Code users of Claude Code got two new alerts in version 2.1.354. One is a warning, which can be dismissed, that prompt caching has been switched off by `DISABLE_PROMPT_CACHING` or by a variable for a single model, for example `DISABLE_PROMPT_CACHING_OPUS`. The other tells a user working in a different window that Claude needs them. It is an optional system notification in the new look, enabled with `claudeCode.systemNotifications`.